**Q: So I opened the AI Services reference in the Zoom plugin hoping it would tell me how to handle webhooks and which Scribe mode to pick, and it's mostly tables. Am I looking in the wrong spot?**

You are. In the Zoom plugin, a partner-built Claude plugin in Anthropic's knowledge-work-plugins repository, `skills/rest-api/references/ai-services.md` is meant for endpoint discovery and inventory: finding which Zoom AI Services operations exist, along with their methods, paths and operation IDs. Guidance on workflows, webhooks and mode selection for Zoom Scribe belongs to the plugin's `scribe` skill, which the reference links as its product skill (`../../scribe/SKILL.md`). Keep the reference for looking up an operation such as `submitBatchAsr`, and open the `scribe` skill for your webhook and mode questions.